**`.env` and `access.json` in the Telegram plugin**

`.env` and `access.json` are the two state files that the Telegram plugin from Anthropic's claude-plugins-official repository keeps in its state directory. The first holds `TELEGRAM_BOT_TOKEN`, and the second holds the access policy. When `access.json` is missing, the defaults apply: `dmPolicy: "pairing"` and an empty allowlist. The `/telegram:configure` skill treats a missing directory or file as "not configured" and not as an error, because the channels directory might not exist if the server hasn't run yet.